After a busy summer season, Olu notices that his guesthouse has a backlog of Google reviews he never answered. He does not know how many there are, and writing each response from a blank page would take his whole evening. He still wants the final say on what appears under his name.

The Windsor.ai for Local Business plugin in the Claude marketplace includes a command for this:

```
/review-replies
```

The command does three things. It finds Google Business Profile reviews without an owner reply, it drafts replies, and it publishes them after the user approves. Olu runs `/review-replies` in Claude, reads the drafts written for the unanswered reviews, and gives his approval. Publication follows that approval, so the replies on the guesthouse's profile are ones he has accepted.